Forecasters at a weather-app company need a short notice telling them what they can no longer do by hand once Claude's Slack configuration is locked to the team's scripts. The developer writing it needs the list.

The lock is Claude Tag read-only mode, which an organization owner enables as **API / Terraform read-only mode** in claude.ai. It makes claude.ai and Slack refuse five kinds of change by a person:

1. Turning Claude on or off
2. Changing other setting values, such as instructions and the model
3. Attaching or detaching Claude Tag Bundles, which give Claude access to things such as repositories
4. Setting up or removing a channel in claude.ai's administrative settings
5. Disconnecting a Slack workspace in claude.ai

The notice should mention that the Claude Tag read-only mode rules list exceptions. The scripts use the Claude Tag API, a beta for Claude Enterprise organizations only.